**Q: If the Common Room plugin gives me a phone script, am I meant to read it out exactly as written?**

No. The formats guide in the Common Room plugin's compose-outreach skill describes the call script as "a guide, not a word-for-word read". The script has three parts, each with a suggested duration. The Opening takes 10-15 seconds. The Value Bridge, the part that explains why the call is worth the prospect's time, takes 20-30 seconds and is the longest of the three. The Ask, which proposes a next step, takes 10 seconds. Added together, the three parts run between 40 and 55 seconds.